# Review notes: moving an OpenAI Apps SDK app to the MCP Apps SDK

These notes review a teammate's plan for bringing an existing app to Claude as an MCP App, meaning interactive UI that an MCP server renders inside the conversation.

**Plan item: "Work out the port from scratch."** Two supported routes exist already. The MCP Apps migration reference describes the move from the OpenAI Apps SDK to the MCP Apps SDK. Alternatively, a coding agent that has the MCP Apps skills can do the migration when asked to "Migrate from OpenAI Apps SDK" or "Convert my OpenAI App to an MCP App".

**Plan item: "Write separate tool metadata for Claude and for the other host."** Drop this item. On the server, `registerAppTool()` registers tools and `registerAppResource()` registers resources, and both generate each host's metadata from a single registration.

**Plan item: "Choose a transport per host in the UI code."** Drop this one as well. When the app calls `App.connect()` with no transport argument, the MCP Apps SDK identifies the host and picks the transport.

**Plan item: "Entry points are finished, since our tools declare them under `openai/ui`."** This needs more work. Entry points let people open an app from the **Artifacts** page in Claude without asking Claude for it. For tools that already declare global entry points under the `openai/ui` key, check what else each tool needs in Claude, using the instructions titled "Mark a tool as a global entry point". Confirm the conditions too. Entry points aren't available in every organization, they need a connector backed by a remote server, and a directory connector gets them only under a Verified listing.